**The `Setting sources` line in `/status`**

`Setting sources` is the line of Claude Code's `/status` output that shows which managed source, meaning which origin of organization-deployed settings, Claude Code selected. Read it by running `/status` inside the Claude Code CLI in a terminal on the developer's machine. With a managed settings file in effect, the line looks like this:

```text
Setting sources: Enterprise managed settings (file)
```

The Code tab of Claude Desktop is the wrong place for this check, because `/status` there opens a card that omits the line.